The `user_profile_id` field of the Claude API's Update Workspace endpoint attaches a user profile to a Workspace, but two kinds of Workspace can't take it. One is a Workspace whose External Key, its customer-managed encryption key configuration, isn't bound to that same user profile. The other is the default Workspace, which can't have a user profile at all.